Two Google-related classes appear in the editor's autocomplete, and the developer of a museum audio-guide CMS has to choose one. The PHP system will have Claude draft exhibit descriptions. The museum's onboarding notes say that it runs on Google Cloud, that Anthropic manages the offering, and that there is a workspace ID.

Those notes describe Claude Models on Google Cloud (Anthropic managed), which the Anthropic PHP SDK supports through `Anthropic\GoogleCloud\Client`. This client is in beta. It also requires `google/auth` as a soft dependency, so the project needs that package installed.

The workspace goes into the constructor as a named argument:

```php
$client = new Anthropic\GoogleCloud\Client(workspaceId: $workspaceId);
```

Alternatively, the developer can set the `ANTHROPIC_GOOGLE_CLOUD_WORKSPACE_ID` environment variable. The other class in the autocomplete list, `Anthropic\Vertex\Client`, is for the Google managed offering.